Token issuance can be limited to calls that come from the Claude Platform on AWS gateway and name `https://api.anthropic.com` or `https://platform.claude.com` as the audience. A custom IAM policy does this by allowing `sts:GetWebIdentityToken` on `"Resource": "*"` and attaching the condition block below, matching how `AnthropicFullAccess`, `AnthropicLimitedAccess` and `AnthropicReadOnlyAccess` scope the action.

```json
"Condition": {
  "ForAnyValue:StringEquals": {
    "sts:IdentityTokenAudience": ["https://api.anthropic.com", "https://platform.claude.com"]
  },
  "StringEquals": {
    "aws:CalledViaLast": "aws-external-anthropic.amazonaws.com"
  }
}
```